# Four Witness Postures Compared: deposition-prep in claude-for-legal

Anthropic's deposition-prep skill, part of the claude-for-legal litigation-legal plugin, instructs Claude to settle the witness's posture before writing a single question. Posture is the category the witness falls into: adverse, friendly, neutral or corporate representative. The skill's reasoning is that question form, the approach to documents and the use of impeachment material all depend on it.

| Posture | Style the skill prescribes | Form in the pivot-fact sequence |
|---|---|---|
| Adverse / hostile | Cross-examination: closed, leading, one fact at a time, to "build the box" | Tight closed leading |
| Friendly / your own | Direct examination: open questions that let the witness tell the story | Controlled open |
| Neutral third-party | A mix, often open to get the story and closed to pin specifics | Mixed |
| Corporate representative | Governed by distinct rules that must be researched | Not separately specified |

The friendly row carries a warning. According to the skill, closed leading questions put to your own witness are usually improper, and they undercut credibility with the factfinder.

A corporate representative, deposed under 30(b)(6) or a state equivalent, raises three matters with their own rules: topic designation, binding the entity, and the distinction between the witness's personal knowledge and corporate knowledge. Claude is told to research the applicable procedure and to confirm what topics were designated, who was produced, and the scope of binding testimony.

The table's third column concerns the sequence of questions that establishes or undermines the pivot fact, the fact the case turns on. The skill calls this the most carefully constructed part of the outline and tells Claude not to default to one pattern when writing it.